Priya runs a small tutoring business, and she has built its mobile app herself in React Native. She wants students and tutors to see each other on video inside the app, and her first question is which package to add.

The Zoom plugin, a partner-built Claude plugin in Anthropic's knowledge-work-plugins repository on GitHub, includes a setup guide for the Zoom Video SDK on React Native. Its first step is to install the React Native wrapper package from npm:

```bash
npm install @zoom/react-native-videosdk
```

Priya runs that command in her project. The package name is scoped, so the `@zoom/` prefix is part of what she types. Installing is only the opening step in the guide, which goes on to wrap the app in `ZoomVideoSdkProvider` and to configure the native Android and iOS prerequisites from the package docs.